Skill and plugin security scanning in Claude Enterprise stops blocking anything when an organization turns it off: members can then use the skills and plugins that the scan had blocked. Turning it back on later doesn't start a scan of the versions that were added while it was off.